Filling in forms and input fields, clicking or hovering on page elements, and navigating and controlling browser tabs are all actions that an AI assistant like Claude can carry out through a Chrome DevTools extension. These actions appear among the key features on the Claude marketplace listing of the plugin Kapture Browser Automation.